**Script gets 403 from the Claude Desktop offline installer URL. Fix?**

Change the host. `claude.ai` can answer a script's request with HTTP 403, so a script that requests an offline installer download URL for Claude Desktop on third-party (3P) should use `api.anthropic.com` in its place. The rest of the URL stays the same. For the Ubuntu x64 package (beta), that turns the first line into the second:

```
https://claude.ai/api/desktop/linux/x64/offline/latest/redirect
https://api.anthropic.com/api/desktop/linux/x64/offline/latest/redirect
```

Make the same substitution for the Windows and macOS URLs, and for tooling that only reads the redirect's `Location` header to detect a new version number.